Running related work as parallel threads is the purpose of a Claude feature that reached Team and Enterprise plans as a beta. Anthropic announced it in the Claude changelog on November 30, 2026, filed under the IT and admins department. The feature is the new Projects, and at the date of that announcement its status on both plans was beta.